An investment analyst spent an evening rewording the same request to an AI tool, trying to find phrasing that gave a usable answer, and he would rather have spent the time on the company he covers. Hebbia, which uses Claude to power its platform, says its users are spared this work. Raymond Verbeke, Strategy Lead at Hebbia, said in Anthropic's case study: "Investment analysts who leverage Hebbia love that they no longer need to become prompt engineers thanks to Hebbia's ability to translate natural language into the most performant prompts." The analyst would state his question in ordinary language, and Hebbia would convert it into a prompt. Behind this is meta-prompting, or prompts that generate other prompts, which Hebbia Product Manager Divya Mehta said is all done using Claude Sonnet.